A translation agency's developer is porting container definitions into a house template that strips unfamiliar networking lines. One line at risk matters for the glossary MCP server that Claude reaches through MCP tunnels on Claude Platform, a research preview feature.

The Docker Compose stack runs two containers: `cloudflared`, which forwards incoming requests, and `mcp-proxy`, which listens on `:8080` and routes them to MCP servers. The forwarding target is written as `localhost:8080`, even though the proxy is another service. The `network_mode` setting makes that address work by placing cloudflared in the proxy's network namespace:

```yaml
cloudflared:
  command: tunnel --no-autoupdate run --url http://localhost:8080
  environment:
    - TUNNEL_TOKEN
  network_mode: "service:mcp-proxy"
```

The template should keep `network_mode: "service:mcp-proxy"` on the `cloudflared` service. It appears in the reference compose file both with and without programmatic access.